**How many Claude Code skills one message can load**

Six skills is the most that a single message typed at the Claude Code terminal prompt can expand: the opening one and as many as five behind it. Claude Code stops expanding once it reaches a token that is not an inline skill the user can invoke. Everything from that point on becomes the shared arguments of all the skills expanded so far. In `/write-tests /fix-issue 123`, the stopping token is `123`. These are the expansion rules for stacked skills, a feature absent from `claude -p` and the Agent SDK.